`notes_last_updated` is the HubSpot date that makes the deal look stale in the cleanup example for crm-autopilot, a skill in Anthropic's Small Business plugin. In that fictional scenario the value is 22 days old. The skill compares it with recent emails and meetings and finds newer activity: an Apr 18 email titled "Re: Acme pricing" and an Apr 20 meeting, "Acme — legal review walkthrough." Neither was logged to HubSpot, so the skill proposes logging both as activities on the deal.